**What's the exact command to package a Claude custom skill on a Mac?**

On macOS, Linux, or anywhere else the `zip` command exists, change into the parent folder, meaning the one that contains your skill directory, and run:

```bash
zip -r my-skill.zip my-skill/
```

Running it from the parent is what makes `my-skill/` the top level of the archive, which is the layout Claude expects when you upload a custom skill. If you build the ZIP with some other tool, the same rule applies: select and compress the skill folder itself, not the `SKILL.md` file and subfolders that sit inside it.